Most production work in an app built on Claude is well served by a model that balances intelligence, speed and cost. Drafting client updates is one example of such daily work. The tier that occupies this sweet spot in Anthropic's lineup is Claude Sonnet. To use its current version, Claude Sonnet 5, a developer sets the `model` parameter of the API call to `claude-sonnet-5`.